**The advisor strategy and prompt caching at Code with Claude**

The advisor strategy was presented at Anthropic's Code with Claude event, in the session "Getting more out of the Claude Platform," as a way to get "a cost-effective intelligence boost." Prompt caching featured in the same session, whose description told attendees that live demos would show them what great prompt caching looks like. The session counted both among Anthropic's latest platform capabilities.